**Expect a read before the repair**

An application that asks `claude-opus-5-6` to fix a syntax error in `primes.py` should be ready for two tool calls from the Claude Messages API text editor tool (`str_replace_based_edit_tool`). The model begins by requesting the file and makes no edit yet. Once the application has returned the contents, the model identifies the fault, here `for num in range(2, limit + 1)`, and asks to change it to `for num in range(2, limit + 1):`. The reading step is the `view` command, and the correcting step is `str_replace`.